**Starting a Clarity review of our website's behavior and don't know where to begin. Which skill in the Microsoft Clarity Skills - Automations.app plugin helps with planning?**

Use clarity-audit-brief. In this Claude marketplace plugin from Automations.app, clarity-audit-brief is the skill that scopes a Microsoft Clarity website behavior audit. Its listing names three jobs. It sets the scope of the audit, it defines the evidence and the success metrics, and it produces a focused evidence collection plan. The result is a plan that says what evidence to gather, along with the metrics by which success is to be judged.